In the Claude marketplace, the developer tier Verified marks plugins that come from developers whose identity has been verified by Anthropic. One plugin that carries this tier is filed under the categories Travel and Trips, and it is used to search live availability and book independent hotels, apartments and villas directly with the property. That plugin is iQuota Hotels, made by iQuota.